**Q: My app needs to read a Zoom Room's settings and sometimes change them. I'm assuming those are two different OAuth scopes, one for reading and one for updating. Is that right?**

Yes, they are separate. The granular scopes reference in the partner-built Zoom plugin, found in Anthropic's knowledge-work-plugins repository on GitHub, maps the two Zoom API endpoints to different actions on the same `room_settings` resource. Get Zoom Room settings is listed with `zoom_rooms:read:room_settings:admin` or `zoom_rooms:read:room_settings:master`. Update Zoom Room settings is listed with `zoom_rooms:update:room_settings:admin` or `zoom_rooms:update:room_settings:master`. The action word for changing settings is `update`, not `write`.